Ingrid, a platform administrator, wants every Claude Code process on her team's machines to start through a company script. She mistypes the script's path, and now the process won't start at all. She had expected it to fall back to running normally.

This is how Claude Code treats `CLAUDE_CODE_PROCESS_WRAPPER`, the environment variable that names a launcher program to start Claude Code through. When the variable is set to a value that can't be used, Claude Code refuses to start the affected process rather than run it without the launcher. The error begins with the variable name and then gives the reason, for example:

```text
CLAUDE_CODE_PROCESS_WRAPPER: launcher `/opt/corp/launcher` is not an executable regular file
```

Ingrid should read the stated reason and set the variable to the absolute path of an executable that ends by calling `exec "$@"`.